Writing, analysis and collaboration are the three areas of model improvement that Anthropic highlights for people who use Claude at work, and it pairs them with a claim of more natural communication. The model credited with these changes is Claude Opus 5.5. Anthropic makes the claims in its listing for "Opus 5.5 for Work," a webinar available on demand in which members of its team walk through what is different about the model.